**Changes to who is alerted about spend limits**

An organization's spend limit alerts target email addresses and roles, and an update to those targets is captured in the Claude Compliance API activity feed. The updated addresses are listed in `alert_emails` and the updated roles in `alerted_roles`. Since both string arrays are declared optional and can be null, a parser should not assume that either is present. The activity type for this change is `platform_spend_limit_alert_emails_updated`:

```
GET /v1/compliance/activities?activity_types[]=platform_spend_limit_alert_emails_updated
```